The API request for removing the zero data retention (ZDR) mark also removes the Enterprise Frontier Safeguards (EFS) eligibility mark from a customer's user profile on Claude Platform, because the request is the same for both. The alternative is the Claude Console, where the platform turns off **EFS eligible** on the profile. Either method comes after the customer's traffic has been moved off EFS. Neither is used for a customer who will be served with ZDR, because that customer keeps the mark.